A value such as `wrkspc_01JwQvzr7rXLA5AGx3HKfFUJ` in the headers of a Claude API response is a workspace ID, recognizable by its `wrkspc_` prefix. It tells the caller where the API key or access token on that request resolved, whether that was a workspace the organization created or the organization's default workspace. The header that delivers this value is `anthropic-workspace-id`, which the Claude API includes alongside two other response headers, `request-id` and `anthropic-organization-id`.